# Memo to a product lead: why the quality bar for our Claude migration sits above the old average

You asked why a cheaper Claude configuration that scored about the same as the old model's average was not accepted as a match. The short answer is that one run at that level does not show parity.

We are searching combinations of model tier and effort level for the lowest cost at equal or better quality, measured on our eval. Each combination must clear a quality floor. The floor is fixed before round 1, and the reason for choosing it is recorded alongside it. A typical choice is the best score the baseline reached across its repeat runs. The choice that is ruled out is waiting for results and then using the baseline mean as the bar.

The mean is a poor bar for a single run. A one-repeat score at or just under it is as likely to come from a configuration that is worse than baseline as from one that equals it, so the score is not admissible as evidence of parity. One measured migration registered its floor above the baseline mean for exactly that reason.

Single runs also move more than intuition suggests. In one measured cost search, the eventual winner passed with 11 of 20 on one repeat and later scored 6 of 20 on the identical configuration. Because of swings like that, a combination that clears the floor only narrowly is run a second time before it becomes the leading candidate. Those figures come from another team's eval, so we measure the spread on ours.